An adoption dashboard for a consulting firm ranks employees by how many Claude chats they "read" each week, and the totals differ oddly between phone and desktop users. The developer counted `claude_chat_viewed` entries from the Compliance API Activity Feed.

A `claude_*_viewed` activity records that a Claude app loaded content, which is different from a person looking at it. Types such as `claude_chat_viewed`, `claude_file_viewed` and `claude_project_viewed` are written each time an app loads the chat, file or project from Anthropic's servers, and repeated loads are not deduplicated.

The web, desktop and mobile apps load at different moments, sometimes in the background. They can also display a cached copy without loading anything. Counts vary by platform for these reasons, and they match neither messages sent nor screens viewed. The dashboard should present the number as content loads and stop ranking readers by it.